**Q: I've got a huge pile of requests to send to Claude and I honestly don't need the answers right away. Is there a cheaper way to run them than one at a time?**

Batch processing is the Claude Platform feature for that situation. It processes large volumes of requests asynchronously, meaning the results come back later instead of while the caller waits on each one, and it does so at reduced cost. Anthropic's Claude Platform page puts a number on the discount: "Save 50% with batch processing." For a large set of requests where an immediate reply isn't needed, the advertised saving from batch processing is half the cost.